Every request that a freelance developer sends to his private server through Claude comes back as HTTP 500. His Anthropic MCP tunnel runs on Docker Compose with manually supplied credentials, as set up by the `/create-docker-mcp-tunnel` command in the mcp-tunnels plugin, and the log of cloudflared, the tunnel agent, says `No ingress rules were defined`.

That message means cloudflared has no local target. In the manual-credentials flow no ingress rules are pushed from the server side, so the Compose file has to supply the target. Both of these lines must be present in the `cloudflared` service:

```yaml
    command: tunnel --no-autoupdate run --url http://localhost:8080
    network_mode: "service:mcp-proxy"
```

The `--url` flag gives the target, and `network_mode` shares the network namespace of mcp-proxy, Anthropic's proxy, so that `localhost:8080` reaches it. After correcting the file, he runs `docker compose up -d`.